**Why the tunnel proxy refuses a key that it doesn't know**

An engineer who edits the reference proxy config of a Claude Enterprise MCP tunnel on Docker Compose should check each key name carefully, because the proxy refuses any key in that file that it doesn't recognize. A typo such as `shutdown_timout` in place of `shutdown_timeout` counts as an unknown key. The behavior comes from one line in `config/mcp-proxy.yaml`: `local_tunnel_client: true`.